Readers of a recipe site keep telling its developer that the site's cooking helper should "feel like Claude in the app." He runs the helper on Claude Fable 5.1 (`claude-fable-5-1`), and he has spent an afternoon asking the model on claude.ai to recite its hidden instructions, pasting the fragments into a notes file.

That effort is unnecessary, because the text is published. The system prompt, meaning the standing instructions that Claude Fable 5.1 uses on claude.ai and the Claude apps, appears in the Claude Platform release notes at https://platform.claude.com/docs/en/release-notes/system-prompts/claude-fable-5-1. He can read the real wording there instead of a reconstruction.

The address ends in the model ID and covers Claude Fable 5.1. That model is legacy: it is still available, and Anthropic suggests considering a migration to Claude Fable 5.2, the current Fable model.